While reviewing a pull request for a hotel-booking concierge, an engineer spots a system-prompt sentence that names the place where the model should run. The author wanted the location of inference fixed and found no better idea.

Claude Managed Agents (beta) has a real setting for it: `model.inference_geo`, a field on the agent. It pins where model inference runs and is the platform's answer to data residency needs. Because it belongs to the agent, the persisted and versioned config that sessions reference, an existing agent gets it through an update with `POST /v1/agents/{id}`, and sessions already running keep their pinned version.

When one session needs a different location, a per-session override is available. Roster uniformity also applies, a rule to account for when the agent works with a roster of other agents.